CMEK, or customer-managed encryption keys, applies on Claude Enterprise to plugin versions in the Plugins API. For each version, the customer's key encrypts the display name, description, version number, release notes, files and list of components, such as its skills and commands. Security posture attestations get narrower coverage: the comments on an attestation are encrypted with the customer's key, and the rest of the attestation is not.